**Q: More agents means faster results, right? I was going to put a Claude Code agent team on a step-by-step refactor of one big file.**

That job is a poor match. Agent teams, the experimental Claude Code feature where a lead session coordinates several teammate instances, bring coordination overhead and consume significantly more tokens than one session does. They do best when teammates can operate independently of each other. A step-by-step refactor of one file is both sequential and a same-file edit, and those are two of the situations where a single session or subagents are more effective. The third is work with many dependencies. Use one session for your refactor, or subagents, which work inside that single session.